**Weekly reflection, commitments and project development with Claude**

Looking back over one's week is one suggested use. Recovering commitments is another, and a third is developing a project from goals and constraints that were already discussed. These three suggestions come from the Claude marketplace listing for Areta, a plugin described there as turning conversations captured with a user's wearable into memories that can be brought into Claude.